**Q: I asked whether I'd make payroll and got asked what's in my bank account. Why does the cash-flow-snapshot skill care, and what if I honestly don't know?**

Anthropic's cash-flow-snapshot skill, in the Small Business plugin, treats "will I make payroll" as a question about the balance, not the net. It therefore tells Claude always to establish the starting cash balance, either by pulling it from connected data or by asking, "What's in the business account right now, and as of what date?" Claude is told never to assume one.

If nobody knows the figure, the forecast still goes ahead with two changes. The output is headed "no opening balance — net change only", and cash-on-hand is dropped from the risk flags.